The `fetch-claude-metrics.sh` script from the Claude Code ROI guide sends three queries to Prometheus. The first sums the cost metric and is stored as `TOTAL_COST`. The other two sum the token usage metric, filtered by the `type` label, and are stored as `INPUT_TOKENS` and `OUTPUT_TOKENS`. In that order, the queries are:

```
sum(claude_code_cost_usage_USD_total)
sum(claude_code_token_usage_tokens_total{type="input"})
sum(claude_code_token_usage_tokens_total{type="output"})
```